**Four file operations behind one Claude API tool**

An application that lets Claude work on files has to handle reading a file or listing a directory, swapping one string for another, writing a new file, and adding text at a line. These map to `view`, `str_replace`, `create`, and `insert`. The application learns which one is wanted from `input.command` in the `tool_use` block of the Messages API response, and it finds the target in `input.path`, a field present on every command. The four operations belong to a single tool, the text editor tool `str_replace_based_edit_tool`.

```json
{"command": "insert", "path": "primes.py", "insert_line": 0, "insert_text": "import sys\n"}
```